Adding up per-team rows in the legacy Claude Enterprise cost report can overshoot the organization's total, since someone who belongs to several RBAC groups (teams) is counted in full under each. For the real total, repeat the query with `group_by[]` removed. Users who belonged to no group on that UTC day share one unassigned row with a null ID. Named teams carry IDs like `rbac_group_012rppKaSVsmTo6NqRDXQXNF`, reusable in the `rbac_group_ids[]` filter. The field is `rbac_group_id`, which `GET /v1/organizations/analytics/cost_report` (scope `read:analytics`) fills only when grouped by it.